**Q: I'm sharing one parser across pointer actions. Should it expect `modifiers` on `hover` too?**

No. In Claude's browser use tool (`browser_toolset_20260801`), the optional `modifiers` input belongs to the five click members: `left_click`, `right_click`, `middle_click`, `double_click`, and `triple_click`. It names a chord held down during the click, for example `"shift"` or `"ctrl+shift"`.

What you can share is the target handling. All five clicks take a `target` of the `Target` shape, meaning a coordinate or a referenced element (one tagged like `[ref_2]` by `read_page` or `find`), and `hover` takes that same shape. The difference is that `hover` only moves the pointer over its target: it never clicks, and its inputs are just `target` and an optional `tab_id`.